Document, regulatory, and enterprise work surrounds the science at life sciences organizations, and some of them use the broader Claude product family for it, according to Anthropic's Claude Science product guide. That family takes in products such as Claude Chat, Claude Cowork, and Claude Code. The organizations that the guide gives as examples are Novo Nordisk, the Garvan Institute, and Benchling.